On the train to a client meeting, an interior designer notices a typo on slide four of the deck she built in Claude, and the client has asked for a version they can edit themselves. Anthropic's October 8, 2026 release of Claude Docs, Slides, and Design out of beta addresses both needs. She can change a doc, deck, or design in the Claude mobile app, so the typo can be fixed from her phone. For the client, decks go straight to Google Slides as editable files. If the client would prefer a download, PowerPoint and PDF exports keep their formatting, which Anthropic describes as looking like what was made in the editor.